**Clearing old tool results from a long Claude conversation**

Old tool results, and the images they contain, sometimes need clearing once a conversation has run for a while. Doing this client-side invalidates subsequent thinking on Claude models with preserved thinking, so the Claude API route is context editing. The request includes the beta header `context-management-2025-06-27` and a `context_management` setting. Inside that setting goes an edit whose type is `clear_tool_uses_20250919`.